The developer of a trivia-night app generates quiz rounds with an agent and assumed that each conversation would vanish once the round was written. Weeks later, the test sessions and their transcripts are still there, and he wonders whether something is broken.

Nothing is broken. In Claude Managed Agents (beta), a session is a stateful resource, and its transcript persists until you delete it. Clearing out old quiz sessions is therefore a step that the developer takes himself.

Zero Data Retention (ZDR) does not change this for the typical setup. The Managed Agents session event stream is not eligible for ZDR. There is one exception, which is self-hosted Managed Agents under Legacy ZDR. Outside that case, the developer should plan on transcripts staying until he removes them.